Mei is writing a trivia helper for her school's quiz club. Some questions are common knowledge and others need a fresh lookup. She started sorting questions herself with a keyword list before sending them on, and the list keeps missing cases.

She can hand that decision to Claude. In Claude tool use, where a tool is a function described in the request that Claude can ask to run, setting `tool_choice={"type": "auto"}` lets the model decide for itself whether to use tools. This is also the default behavior when working with tools, so writing it out makes the default explicit. With the Anthropic Python SDK:

```python
response = client.messages.create(
    model="claude-haiku-5-5",
    messages=messages,
    max_tokens=2048,
    tool_choice={"type": "auto"},
    tools=[web_search_tool],
)
```

`web_search_tool` is her search tool definition. A detailed system prompt helps Claude judge when a call is warranted.